Right after deploying, Aisha watched her Claude Code runner pods restart again and again. The pod events showed failed health checks, all during startup.

In a Claude Code self-hosted environment (public beta on Team and Enterprise plans), nothing answers on a runner's health port until it has registered and finished its startup checks. The Kubernetes recipe uses these probes:

```yaml
readinessProbe:
  httpGet:
    path: /healthz
    port: 8080
  initialDelaySeconds: 5
  periodSeconds: 10
livenessProbe:
  httpGet:
    path: /healthz
    port: 8080
  initialDelaySeconds: 30
  periodSeconds: 30
```

Under these settings, a runner that isn't serving within about 90 seconds gets restarted by Kubernetes. Since Aisha's liveness probe is failing during startup, she has two remedies: raise the liveness probe's `initialDelaySeconds`, or add a `startupProbe` to the container.